The clangd-lsp plugin for Claude Code, which provides the C/C++ language server clangd, has a README that offers Windows users two ways to install it. One is a download from the LLVM releases page at github.com/llvm/llvm-project/releases. The other is a single command:

```bash
winget install LLVM.LLVM
```

The package identifier passed to `winget` in that command is `LLVM.LLVM`.